**Monetary values in the Claude Enterprise Admin API**

Monetary values in the Claude Enterprise Admin API (public beta, Enterprise plans with usage credits enabled) are strings in minor units of the organization's billing currency, which means cents for USD. The string `"50000"` represents 500.00 USD. Parse it as a decimal and divide by 100 to display dollars, and avoid binary floating-point for large values. `period_to_date_spend`, the usage credit a member has accrued since the start of the current period, follows the same format and may include a fractional part, for example `"41280.125"`.